**I want to estimate what losing thinking blocks would cost us. Is adding the beta header to some traffic enough of an experiment?**

It answers a different question. On a Claude API request that gets no error, the `thinking-binding-controls-2026-08-01` header alone records preserved-thinking prefix failures (history edited before a replayed block) as `thinking_mismatch_allowed` and drops nothing. That helps you find edits in production, but no reasoning was lost, so it measures nothing about enforcement.

To see the cost, set the behavior explicitly inside `thinking`:

```json
{"block_binding": {"prefix_mismatch_behavior": "drop_block"}}
```

Copy the spelling exactly, since `block_binding.prefix_mismatch_behavior` is the only documented name.